Priya has just joined a small investment firm that buys apartment buildings, and her team already works in Claude. Her manager asks whether anything can be added to Claude to review deal paperwork while showing where each finding comes from.

CREparser Deal Review fits that request. It is a connector listed in the Claude marketplace on claude.com, and its listing describes it as "Cited reviews of rent rolls, T12s, OMs, loans and leases." T12s are a property's operating statements, and OMs are offering memoranda. The word "cited" answers her manager's second condition, since the listing says every figure links to the highlighted passage or spreadsheet cells it came from. To get it, Priya opens the CREparser Deal Review listing at claude.com/marketplace/plugins/creparser-deal-review-connector and selects "Add to Claude," which opens in a new tab.